**Uploading from one app and chatting from another**

Suppose a Claude Enterprise user uploads a file from a desktop app and afterward sends a message from a browser. With **Check files** on, the Inference hooks file frame describes the uploading app, whereas prompt frames and tool call frames normally describe whichever app sent the most recent user message. The two labels can therefore differ. A script or scheduled run may have no label, leaving it `null` or absent. The field holding this label is `source.client`.